**Look earlier than the block that was rejected**

Suppose `claude-opus-5-5` rejects a request at `messages.1.content.0`. Whatever your code altered comes ahead of that first named block, so the search starts there and moves backward. The Claude API may help by saying what differs: the `system` prompt, the `tools`, the first message or block that doesn't match, content added or lost, or an earlier thinking block left out or reordered. Don't build string matching on that hint, as Anthropic can reword it. This is the 400 error for preserved thinking that reads "The block is bound to a different conversation."